**Does a successful response prove my thread was saved?**

*I always assumed a served create request is a stored one.*

Not with threshold compaction (beta) on Claude API message threads. The API can answer a request without storing it, and the next continue request then returns a 404 error.

This might happen if the `compaction` block isn't in an `assistant` message with no messages before it, or if the request ends with an `assistant` message holding anything besides the block. It does happen when a create request keeps the messages before a block that has a summary, and the response doesn't tell you.

A safe `messages` value for the create request:

```json
[
  {
    "role": "assistant",
    "content": [
      { "type": "compaction", "content": "Summary of the conversation: ..." }
    ]
  }
]
```